**Q: Our developers all use Claude Code on their laptops, and we already have a terminal tool for booking rooms. Is there anything I have to build so Claude can book rooms too?**

Nothing new. Claude Code can run your existing command line tool (CLI) on the developer's computer, using the same command a person would type:

```
rooms book --people 6 --at 14:00
```

The CLI is the right pick when both conditions hold: the people who need the system use only Claude Code on their own computers, and the CLI already exists. Claude can do whatever the CLI's saved sign-in permits, so sign it in with an account that can do only what Claude needs.